**Denying a connector in cloud and self-hosted runner sessions**

To have a connector denied in Claude Code's cloud sessions and self-hosted runner sessions as well, an entry written as `claude.ai <name>` does the job as of version 2.1.328. That release extended the reach of such entries to those two kinds of session. The entries belong in the list called `deniedMcpServers`.